**I type the way I talk, which means I ramble. Could you show me a messy prompt for Claude and a cleaned-up version of it?**

Here is a pair from the Claude Academy course "Claude with Amazon Bedrock", which uses it to illustrate being clear.

Vague: "I need to know about those things people put on their roofs that use sun - those solar panel things, I think they're called"

Clear: "Write three paragraphs about how solar panels work."

The first version circles the topic and never says what Claude should produce. The second uses simple language, names the subject outright and leads with the task, including how long the answer should be.